`Connection closed mid-response` and `Response stalled mid-stream` are older wordings of two Claude Code errors, used before v2.1.227. `Connection closed mid-response` became `Connection lost mid-response`, shown when the connection drops during a streamed response. `Response stalled mid-stream` became `The response stopped arriving`, shown when the connection stays open but stops delivering data. Both current messages are variants of the notice that the response may be incomplete.